**What replaces my `count_tokens` call when I port to bedrock-runtime?**

*Our Python service calls `client.messages.count_tokens` against the Claude API. We're porting it to Amazon Bedrock (bedrock-runtime) with Claude Haiku 4.5, and I expected the counting step to work the same way there.*

The route is different. On Amazon Bedrock (bedrock-runtime), token counting is done through Amazon Bedrock's `CountTokens` API, so that is the API your ported service should use to measure a prompt's tokens before sending it.

Your model choice is fine, since Claude Haiku 4.5 is one of the four models supported for token counting on bedrock-runtime. The other three are Claude Opus 4.6, Claude Opus 4.5 and Claude Sonnet 4.6. Check that list again if the service later changes models.